**The `env` key in a Claude apps gateway policy and developer approval**

In a Claude apps gateway managed policy, `env` lists environment variables that are merged into the Claude Code process on each matching developer's machine. Claude Code applies some of them with no security approval dialog, for example model selection settings and numeric limits. Other delivered variables can need the developer's approval first. A non-empty proxy variable, base-URL variable, or `OTEL_EXPORTER_OTLP_ENDPOINT` value requires approval every time one is delivered. Whenever a variable needs approval, the dialog shows its name.